**Short request, ambitious result?**

*I've always heard that brief prompts leave the model room to impress you. True for Claude?*

Don't count on it. With current Claude models, including Claude 4.6 and later models and Claude Haiku 4.5, you should not rely on the model to work out from a vague prompt that you want more than the task strictly requires. Extra scope or effort needs an explicit request. This version is less effective:

```text
Create an analytics dashboard
```

This one is more effective:

```text
Create an analytics dashboard. Include as many relevant features and interactions as possible. Go beyond the basics to create a fully-featured implementation.
```

The two added sentences tell Claude directly that you want more than a basic implementation.